Two kinds of prompting can hold up a long Claude Code run: approving individual tool calls and starting each new turn. The first is removed by auto mode, which approves tool calls inside one turn but never begins another, leaving Claude to stop when it considers the job finished. The second is removed by `/goal`, which has a separate, fresh model test your condition after each turn, so the working model isn't the one that declares completion. Since each handles a different prompt, they work well together.